# Troubleshooting: Get Service Account does not accept your request

**Product:** Claude API, Get Service Account endpoint.

**Symptom:** You run the following command to look up a service account, and the lookup does not succeed.

```bash
curl https://api.anthropic.com/v1/organizations/service_accounts/$SERVICE_ACCOUNT_ID \
    -H 'anthropic-version: 2026-10-21' \
    -H "Authorization: Bearer $ANTHROPIC_API_KEY"
```

**Check what `$ANTHROPIC_API_KEY` contains.** The name suggests an API key, so it is easy to fill it with an Admin API key. Admin API keys are not accepted by this endpoint. The bearer value must be an OAuth access token.

**Check the token's scope.** Being an OAuth token is not enough. The token needs the `org:admin` scope before it can read a service account.

**Get a token that qualifies.** A suitable token comes from one of two places. You can run `ant auth login --scope org:admin`, or you can use a token issued through a workload identity federation (WIF) rule. Put that token in the variable and run the command again.

**Check what `$SERVICE_ACCOUNT_ID` contains.** The last path segment is the service account's ID. Those IDs carry the prefix `svac_`, as in `svac_01SDCCSbTxrXDpWc1phhtcfK`. If the variable holds a name such as `ci-deploy-bot`, or any value that lacks the prefix, replace it with the account's `svac_` ID.